**How would I render "Searched for…" inline, at the exact spot in Claude's reply where the search happened?**

Walk the transcript's response entries. In Claude for Foundation Models (beta Swift package, OS 27), each server tool call is an empty text segment in a `Transcript.Response` entry. `claudeServerToolActivity(for:)` returns a `ClaudeServerToolActivity` for such a segment and `nil` for any other:

```swift
for case .response(let entry) in session.transcript {
  for segment in entry.segments {
    if let activity = entry.claudeServerToolActivity(for: segment) {
      if case .webSearch(let search) = activity.content { print("Searched for \(search.query)") }
    } else if case .text(let text) = segment {
      print(text.content)
    }
  }
}
```

One exception applies. If the model also calls a client-side tool in that turn, the server tool's result can land in a later response. The method then returns the call with no `outcome`, and only `session.transcript.claudeServerToolActivities` pairs the call with its result.